**IP allowlisting is no substitute for agent controls**

IP allowlisting (beta) filters the requests you send and has no containing effect on Claude Managed Agents (beta) agents themselves. A session in a cloud environment has no address to put on the list, and that holds even when a scheduled deployment launches it. You still have to limit the environment's network. An agent holding a Claude API key or Claude API access token is not contained by the allowlist either, so keep both away from the agent, even in a vault.